A CLAUDE.md file can need two different kinds of upkeep: bringing it back in line with a codebase that has changed, and adding context that a session showed to be missing. Anthropic's CLAUDE.md Management Plugin in `claude-plugins-official` offers a separate tool for each need, and the two complement each other. Alignment with the codebase is handled by the `claude-md-improver` skill, while session learnings are captured by the `/revise-claude-md` command.